**Argo CD manages our Claude Enterprise MCP tunnel. I figured the CA fingerprint command for Helm wouldn't apply to us. What do we run?**

The Helm command does apply. Argo CD installs, and `kubectl apply` installs including Kustomize, use it unchanged. It pulls the certificate authority (CA) certificate from the Kubernetes secret, base64-decodes it and prints the SHA-256 fingerprint as 64 hexadecimal characters:

```bash
kubectl -n mcp-tunnel get secret mcp-tunnel -o jsonpath='{.data.ca\.crt}' | base64 -d |
  openssl x509 -noout -fingerprint -sha256 | cut -d= -f2 | tr -d : | tr A-F a-f
```

If your install has another name, put it in place of `mcp-tunnel`. The command is for release 3.0.0 or later; on earlier releases, ask your Anthropic account team. An install with your own server certificate skips this command and fingerprints the `ca.crt` of the CA that signed its deployed `tls.crt`.